Single points of failure and excessive management overhead are examples of the structural problems Claude is told to flag while helping to plan an organization with Anthropic's human-resources plugin. Alongside those flags, Claude is directed to produce sequenced hiring roadmaps, headcount plans that include cost modeling, and org charts in text form. These output instructions come from the org-planning skill in the knowledge-work-plugins repository on GitHub.